**Q: I picked an old conversation from the list that `claude --resume` shows, and Claude Code printed an error and quit. Why doesn't it just load what it can?**

Claude Code couldn't read or process the saved transcript for the session you selected, and it ends the process rather than continue in a partially loaded state. It prints this message and exits with code 1:

```text
Couldn't resume the session.
Run claude --resume <session-id> to try again, or claude to start a new session.
```

The second line gives you the command to retry, including the session ID. Before v2.1.216, a failed resume from the `claude --resume` picker didn't show this message; it stayed on the `Resuming conversation…` spinner indefinitely.